After merging question files from three contractors, Dmitri suspects that his recipe assistant's test set now holds repeats, cut-off rows and far too many baking questions. He wants every row checked without reading them all.

Tier 1 of the task audit in Anthropic's eval-audit-and-sweep skill (anthropics/cwc-workshops repository) covers this. It has Claude consider writing a short script that loads every task in the evaluation set and reports the exact- and near-duplicate rate, label or category balance, prompt-length and expected-answer-length distributions when applicable, schema validity and missing-field counts, and any obviously malformed rows. Storage formats vary from one eval to another, so two or three rows are inspected first and the script is coded to whatever schema turns up. The skill's audit guide calls these checks cheap and exhaustive: they catch skew, duplicates, truncation and broken rows however large the set is.